**My manager asked two things: "who signed off on this risk and for how long?" and "which risks are we carrying right now?" Same Compliance API data for both?**

They come from different places. In claude.ai Security posture, accepting a risk is an attestation, which is a person's recorded statement about a control. The first question is about history, so look at the Security posture events in the Compliance API Activity Feed. They tell you who accepted which risk, when, and until when.

The second question is about the present, and for risks in effect you use the current results from the Compliance API endpoint. Those current results are also what you would feed into a dashboard or use to verify events that you have stored. Expect some differences between the page, the endpoint, and the feed, because the endpoint's response leaves out some controls and some attestations.